Keeping Claude Code current with the latest features and security fixes is a periodic manual task when it was installed through WinGet, since those installations do not update on their own. The upgrade is one line:

```powershell
winget upgrade Anthropic.ClaudeCode
```

It uses the same package name, `Anthropic.ClaudeCode`, as the command for the WinGet install method, `winget install Anthropic.ClaudeCode`.